**Decision guide: which rung answers for an unsupported system?**

In the Claude for Manufacturing plugin, the `onboarding` skill has a connector options step (Step 12) that reports how a plant's systems could be reached. It tells Claude to put the questions below to each system in order and to stop at the first rung that gives an answer. The three rungs are the plugin's registry of known systems, a search for a vendor-published MCP (Model Context Protocol) server, and the registry's access tier.

**Does the registry answer?** The registry is always consulted first. If it answers, the check ends there.

**No row, and web search is available?** Claude is told to search for an MCP server published by the vendor. A result counts only when it sits on the vendor's own domain or is linked from the vendor's own documentation. The report gives the vendor, the URL and the documentation page the result came from. Any beta, preview or labs label is reproduced exactly as the vendor states it.

**No row, and web search is unavailable?** The skill says this is common in Cowork and in scheduled runs. Claude is to state that search is unavailable and answer "not in our registry — check your vendor's docs for an MCP server". Answering from memory is forbidden, on the skill's reasoning that a URL recalled rather than found is an invented one.

**No MCP at all?** The step falls back to the access tier that the registry lists for that kind of system: REST API, OData, SQL or export. It also states what the plugin's `custom-connector` skill would need from the plant in order to build on that tier, for example an API user, a read-only database view or an export path.